**User and user invite tools in the Retool plugin for Claude**

The Retool plugin for Claude has two tools for users and six for user invites, as shown on its Claude marketplace page. The user tools are:

```
retool_list_users
retool_get_user
```

The user invite tools are:

```
retool_create_user_invite
retool_list_user_invites
retool_get_user_invite
retool_delete_user_invite
retool_set_user_invite_attribute
retool_delete_user_invite_attribute
```

User invites form the largest group in the plugin's list of 23 tools, and two of the six names refer to an invite's attribute.